The Compliance API has no self-service off switch in a Claude Console organization that has Enterprise Frontier Safeguards (EFS). EFS is in beta, and on Claude Platform on AWS the Compliance API turns on and starts recording activity when the organization accepts the EFS terms. From that point, you can't disable it yourself. Review this consequence before you click **Accept terms**, because it applies to the organization and not only to the workspaces where you plan to use EFS.